**Q: If I ask Claude for a legal memo on my discovery documents, what do I get back? Just text in the chat?**

You get a document. Asked for a legal memo that analyzes discovery documents, Claude produces a comprehensive legal analysis in .docx format, organized into clear sections with citations to the source documents. In one example involving 40 discovery documents from a software vendor dispute, the analysis included a chronology of 52 key events along with findings on scope changes and missed milestones, all cited so the source materials were easy to locate for briefing or settlement discussions. The citations still need a lawyer's review: verify the cited document numbers, dates and quotes before using any of it in a filing.